Fewer permission prompts, without any guarantee of safety, is the trade-off Anthropic spelled out on November 30, 2026 when it let Claude Code cloud sessions act on a user's own computer in research preview. Commands from the cloud session are executed locally and the user is not asked to approve each one. The name for this way of working is auto mode.